**Q: Is the Claude Cookbook only about the Agent SDK? That's the only part I've seen linked.**

No. The Agent SDK series is one part of it. That series is a run of Python notebooks for the Claude Agent SDK, going from a simple research agent to sophisticated multi-agent systems, with each notebook building on the last. The full Claude Cookbook is broader and holds recipes across Claude products. If your question is about building agents with the Agent SDK in Python, start the series at the one-liner research agent. For recipes on other Claude products, browse the full Claude Cookbook.